A tech lead inherits a ten-year-old banking app backend with hundreds of API routes. He suspects many are dead, yet nobody has the patience to trace each one, and everyone fears breaking something by deleting it.

Anthropic's post "Preparing your security program for AI-accelerated offense" lists pruning stale code and systems as a job where AI can help directly. Identifying unused code is tedious, and Anthropic notes that AI models are good at tedious tasks.

The model needs read access to two things, the codebase and the traffic logs. With both, Anthropic says, it can list endpoints that have no callers and have not received traffic. From there it can explain what removing each one would affect, which speaks to the team's fear of breakage. The security reason for the cleanup is Anthropic's principle that the smaller the exposed surface, the less there is to attack.